Screenshots, text notes and zipped project folders make up much of what a landscape design firm uploads to Claude. The developer's tag-based filter has been waving all of them through, since none comes back with a classification.

With Inference hooks file checks (beta, Claude Enterprise), Anthropic reads Microsoft Purview sensitivity labels from Word, Excel, PowerPoint and PDF files. For kinds of file it doesn't read labels from, such as an image or a text file, the file frame's `sensitivity_labels.type` is `not_applicable`.

That answer carries no information about the file. A person can also cause it, for example by putting a labeled file in a ZIP file, so an automatic allow is easy to reach. The AI security server should choose allow or deny from the frame's other fields, and from the content if **Send file content** is on.